`Sources` in C# and Go, or `sources` in JSON, is part of every channel or workspace object from the Claude Tag API (beta, Claude Enterprise organizations only). It reports the level that each setting's value comes from. For all settings other than instructions, the entry depends on the kind of read. A read of what applies (`include_inherited=true`) names the level that sets the value, or gives `{"type": "default"}` when no level does. A read of stored values names the channel or workspace itself for a setting that's set, and gives `null` for one that isn't.